**Subtle criteria, frequent runs, or something between**

When the quality criteria in a Claude app eval are nuanced enough that a weaker grader would miss the point, the extra cost of `claude-opus-5-6` as judge is justified. If the priority is low cost and enough speed to grade every PR, `claude-haiku-5-5` fits. Between those needs sits the balanced option, `claude-sonnet-5-6`. The same reasoning covers a judge scoring one output (pointwise) and one comparing two (pairwise). One exclusion applies: the exact model being evaluated should not judge itself.